A nested skill, in SEP-2640 (the MCP Skills Extension, created 2026-04-23), is an Agent Skill located in a descendant directory of another skill. From the enclosing skill's perspective, the nested skill's directory and files are ordinary supporting files, and reading them is ordinary reading. A nested `SKILL.md` read in this way is ordinary markdown. Hosts MUST NOT act on its frontmatter, the YAML block at the top of the file.